Sending `billing_policy` in a Claude API request is what makes a beta header necessary for Linked billing, the feature through which a customer's Claude organization pays for an app's usage. A request that leaves `billing_policy` out can go without that header. So an engineer reviewing an app's requests can sort them by that one field. For those that include it, the header value to send is `user-profiles-billing-2026-10-01`. The feature's availability on the Claude API is beta.